**Troubleshooting the Agent SDK Workshop**

These entries cover the anthropics/agent-sdk-workshop repository, which teaches the Claude Agent SDK for Python. Everything in it runs through one entry point, the `./workshop` command.

*Something broke and the cause is unclear.* Begin with `./workshop check`. It verifies the Python version, the API key and the SDK, and it catches most setup issues. The same command is meant to be run before you start the exercises.

*I am on Windows and don't know how to invoke the command.* Prefix it with `python`:

```bash
python workshop check
```

*My Python is older than 3.10.* Upgrade it. The workshop needs Python 3.10 or later because the SDK relies on modern type syntax.

*I suspect that a tool needs a login for some outside service.* None of them do. Each tool reads from local mock data, so the only credential involved is your Anthropic API key, and no external service takes part in the tools' lookups.

*The guided demo agent's answer is surprising, and I want to see what it received.* A plain `./workshop demo` runs the agent. Adding a flag displays the full context that the SDK is sending to the model:

```bash
./workshop demo --show-prompt
```

*The agent still remembers earlier runs, and I want to begin again.* Clear all memory files for a fresh start:

```bash
./workshop reset
```